A craft brewery's label-copy tool groups failed Claude API calls by a short machine-readable reason. The developer assumed every failure has one, and the grouping breaks on those that don't.

That reason is the error code, found in the response at `error.details.error_code`, and some errors come without it. In the Anthropic Python SDK (latest version), `anthropic.APIStatusError` offers it as `e.error_code` and the complete `error.details` object as `e.details`, in both cases only if there is one. Two other attributes help with grouping: `e.status_code` is the HTTP status, and `e.type` is `error.type`.

```python
client = anthropic.Anthropic()

try:
    client.messages.create(
        model="claude-opus-5-6",
        max_tokens=1024,
        messages=[{"role": "user", "content": "Write label text for a smoked porter"}],
    )
except anthropic.APIStatusError as e:
    print(e.status_code)  # HTTP status
    print(e.type)  # error.type
    print(e.error_code)  # error.details.error_code, if any
    print(e.details)  # error.details, if any
```